# How to turn off Claude Code's `cmd` deletion check

Enabling the PowerShell tool in Claude Code brings deletion checks that are independent of the critical-path list used for Bash `rm`. They cover the `Remove-Item` cmdlet and four `cmd` built-ins: `rd`, `rmdir`, `del`, and `erase`. The check on the `cmd` built-ins can be switched off.

**1. Confirm that the check is what blocks you.** It exists in Claude Code v2.1.283 or later. By default it denies, in every permission mode and with no prompt, any of the four built-ins run through `cmd` against a system path: the filesystem root, a drive root, a top-level directory of either, or your home directory. A trailing wildcard is counted as the folder it empties. As a result, `cmd /c del /q C:\*` is blocked, whereas `cmd /c del /q dist\*` in your project is not denied and needs no change to the check.

**2. Set the variable in the environment that launches Claude Code.** In Windows PowerShell:

```powershell
$env:CLAUDE_CODE_DISABLE_POWERSHELL_CMD_RM_DENY = "1"
claude
```

In Windows CMD:

```batch
set CLAUDE_CODE_DISABLE_POWERSHELL_CMD_RM_DENY=1
claude
```

**3. Keep it out of settings files.** An entry for `CLAUDE_CODE_DISABLE_POWERSHELL_CMD_RM_DENY` in a settings file's `env` block has no effect, since Claude Code ignores it there.

**4. Know what remains.** The variable removes only the `cmd` check. Claude Code continues to deny `Remove-Item` on a system path.